**Redirecting Claude Tag with a change of plan**

A redirect changes the target of a task that Claude Tag is already running in Slack. Reply in the task's thread with something like:

```text
Change of plan: target the staging config instead, and post the diff here before applying anything.
```

Because the message lands in the same thread, Claude keeps everything the session has learned so far. The request for the diff first gives you and the channel a chance to review the change before Claude applies it.